A new hire from a startup drafts slides that call a quarter "pretty good" and mention "a lot of" interest, and a senior banker says the tone is off. The ib-check-deck skill in the Pitch Agent plugin of Anthropic's anthropics/financial-services repository starts its language polish step from the point that investment banking decks have a register, an expected style of wording. It has Claude scan for anything that breaks that register: casual phrasing like the two examples above, contractions, exclamation points, vague quantifiers without numbers, and inconsistent terminology for the same concept. For replacement patterns, the skill points to its file `references/ib-terminology.md`.